Lena is a freelance web designer on a Max plan. She wants to text Claude Code from a café while it works on files on her desktop at home, but she read that an administrator has to turn something on first, and she has no administrator.

Claude Code channels fit this need. A channel is an MCP server that pushes messages into a running session, and the feature is in research preview. On Pro, Max, and Ultra plans, channels are available without the `channelsEnabled` managed setting that Team and Enterprise organizations need. Lena installs and configures a channel plugin, then opts in for each session with `--channels`:

```bash
claude --channels plugin:telegram@claude-plugins-official
```

Events arrive only while that session is open, so she leaves it running in a persistent terminal or background process before she heads out.